**Same meaning, different bytes**

Two transcripts can read identically to a person and still differ for the Claude API: a run of spaces inside a code sample has been collapsed, a number is printed in another format, a key has been coerced, or a plain string has become a content block. Preserved thinking (Claude Fable 5.2, Claude Haiku 5.5 and other supporting models) ties earlier reasoning to the messages before it and forgives only a fixed list of differences, so such changes can cost that reasoning. The usual origin is a lossy round trip through dataclasses, ORM objects or a normalization step.